Before ordering genes, a protein production lead wants to know which designs may be hard to express, tag or handle. Section 6, Developability, of the dossier template in binder-gauntlet (the miniprotein binder skill in Anthropic's life-sciences GitHub repository) gives a per-design table plus prose on recurring flags. It covers exposed liabilities with interface membership, pI (isoelectric point), net charge, the largest ± charge patches, and hydrophobic patch and SAP-like maxima for interface versus free surface. It also covers aggregation-prone windows, protease-exposed sites, stability/designability proxies, a free terminus recommendation, host/A280/gene-synthesis notes, interface His, intended format and PK (pharmacokinetic) implication, and epitope density if computed. Designs are compared to reference proteins when those are available. Pass/fail language is not allowed without a sourced threshold.